**Diagnosing a session ID that returns no transcript**

When the Compliance API gives no transcript for a Claude Enterprise local session, the status code narrows the cause. A 400 Bad Request can mean the ID is malformed. A 404 Not Found may indicate zero data retention, an organization beyond the key's access, a nonexistent session, or a session whose calls have all aged out. If only its oldest calls expired, the session still loads: the retained messages follow a single empty `content_unavailable` placeholder whose reason is `retention_elapsed`.